The primary owner at a language school is away, and an organization owner is setting up a credential for a developer's Claude Enterprise status page. The page should display the organization's security standing and name whoever attested to it.

The audit scope `read:org_audit` would reveal that name, but only the primary owner can create a key with it. The other route uses two Compliance API scopes, which an organization owner may select on an Enterprise Admin API key for their own organization:

- `read:compliance_org_data`, which reads Security posture
- `read:compliance_user_data`, which reads records such as organization users, chats and files

Seeing who made a Security posture attestation takes both scopes together; either one alone is insufficient. Even then, the name appears only where the endpoint returns it for the organization, and both scopes work only while the Compliance API is on.